Helen manages operations for a small software team and is setting up a morning Slack digest for a colleague. Before filling anything in, she wants to know which settings she can control and where each one goes.

The daily-brief quickstart in `anthropics/claude-quickstarts`, a scheduled Claude Managed Agents agent, ships a template called `preferences.example.md`. It is organized into nine sections, in this order:

```
## Reader
## Destination
## Sources
## Length
## Mentions
## Retired topics
## Exclusions
## Temporary rules
## Stop condition
```

Reader identifies the person being briefed. Destination names the channel to post to, and Sources lists the channels and repositories to read. Length and Mentions shape the post, while Exclusions lists what to skip. In the template, Retired topics reads "None yet." and Temporary rules has no entries. Stop condition holds the line that ends the briefs when it says `STOP`.